**Default model** is a Claude Tag setting that a channel manager can change on the **General** tab of a Slack channel's Configure page. It determines the model that new threads in that channel start on. The choices are limited to models the organization allows, and selecting **Inherit** keeps the workspace or organization default. Channel managers exist on the Enterprise plan; they are members of the Claude organization who can set up Claude in the channels assigned to them without the Owner role.